An advisor who sees only a percentage cannot check how an effective tax rate was reached. Showing the tax paid in dollars and the income amount it was measured against lets them redo the math themselves. For that reason a rate standing alone is ruled out in the prior-year tax look-back that Claude prepares under the `estate-and-tax-brief` skill, part of Anthropic's Claude for Financial Advisors plugin.